**Q: I'm building an app on Claude, and two things matter to me: the output has to come back in the same format each time, and odd inputs need to be handled properly. Which prompting technique should I reach for?**

Try one-shot or multi-shot prompting, which means placing sample input/output pairs in your prompt to guide Claude's responses. These techniques are especially useful in the two situations you describe: when you need consistent, well-formatted outputs, and when you want tricky edge cases handled reliably.

For formatting, include an example whose output has the exact shape you expect, such as your specific JSON structure. For odd inputs, add examples of the difficult cases with the right answers. In a tweet sentiment classifier, that could be a sarcastic tweet labeled "Negative". Multi-shot prompting, which uses multiple examples, suits such tricky scenarios.